Adversity Response Planning, a skill in Anthropic's Bio-Research plugin, describes adversity in a research project as both inevitable and opportune. It is inevitable, the skill says, because almost every project suffers an existential crisis or a sharp turn. It is opportune because two valuable outcomes are possible. One is fixing the problem and upgrading the project at the same time. The other is developing the skill of reasoning your way out, which it calls the best growth opportunity.